**Text that Claude receives but never cites**

Not everything in a document sent to the Claude API can back up a claim. Take a product manual whose warranty note is placed next to the document as background information. With citations enabled, the model receives that note, yet no citation quotes it as supporting text. This is how the optional `context` and `title` fields of a `document` block behave. For the warranty note to be quotable, it has to sit in the one place that citations draw from, the document's `source` content.